A product designer is comparing shopping add-ons for Claude and keeps a spreadsheet with one column for the named functions each add-on exposes. She has reached the delivery service on her list and needs the exact identifiers to fill in the cell.

The Glovo listing in the Claude marketplace has a part headed "Tools", and it names two:

```
search_products
render_products_carousel
```

The listing gives only these names, with no parameters or individual descriptions, so her column can record the two identifiers and nothing more detailed. For context in a neighbouring column, she can use the listing's overall description: Glovo in Claude helps users find what they need in their city, refine results by budget, brand, features, ratings and preferred stores, and then go to the Glovo app or website to complete the purchase.